Five features mark a science plan written for an OpenSciEd classroom: Claim–Evidence–Reasoning (CER) as the formative writing structure; a class tracking board or "what we know / what we're still figuring out" updated every lesson; consensus model revision as the main way of building explanations; a posted driving question revisited at the close; and learning targets worded "Students will figure out…" or "Students will use [SEP] to [DCI/CCC]", with slots for a practice and a core idea or crosscutting concept. Anthropic's `k12-lesson-plan-creation` skill requires them, on top of the grade-band structure, for "OSE-confirmed" teachers.